On Amazon Bedrock, Claude Fable 5.2 and Claude Mythos 5.2 are served on a single endpoint, `bedrock-runtime`. Requests identify the model with an inference profile ID, for example `global.anthropic.claude-fable-5-2` for Claude Fable 5.2 or `global.anthropic.claude-mythos-5-2` for Claude Mythos 5.2. The Mythos model has an additional limit that applies on Bedrock as elsewhere: it is available only to organizations verified through Anthropic's verification programs.